**Surviving a sandbox startup failure in a TypeScript Agent SDK loop**

If a sandbox enabled through the `sandbox` option does not pass its startup check, a single message `query()` call in the TypeScript Agent SDK does two things in order: it yields a `result` message, then it throws. Code that should keep running afterward needs a try block around the `for await` loop:

```typescript
try {
  for await (const message of query({ prompt: "Hello", options: { sandbox: { enabled: true } } })) {
    console.log(message);
  }
} catch (error) {
  console.log(error);
}
```

The yielded message explains the failure in `errors`, and its `subtype` is `"error_during_execution"`.